An office manager at a small architecture firm keeps a dated log of when the terms change for each piece of software that staff use. One of the architects pays for Claude Pro, and the manager finds a gap in the log for spring 2024. She remembers that Anthropic revised something around then but cannot recall the document or the day.

The document is Anthropic's Consumer Terms of Service, and the changes in question took effect on May 1, 2024. That is the date to record. Anthropic described the revision in a support article in its Privacy Center titled "Consumer Terms of Service Updates," and explained that it reviews its policies and terms to give users the highest level of protection and clarity. For her log, she enters the document name, the effective date of May 1, 2024, and a note to read the updated terms in full.